The GitHub plugin for Claude Code supports exploring code as well as managing it. Users can search repositories, and they can browse code, analyze commits and understand project structure. The reach of the browsing, commit analysis and structure work extends across all the repositories that the user has access to on GitHub.